# How to make `respx` and `pytest-httpx` work with `anthropic` Python SDK 1.x

`respx` and `pytest-httpx` stub HTTP by patching `httpx`. The `anthropic` Python SDK 1.x uses the `httpx2` fork, so under pytest these mocks need `httpx2.alias_httpx()` to run ahead of them and ahead of the test modules. An early pytest plugin, loaded with the `-p` flag, provides that ordering.

**1. Create the plugin module.**

```python
# tests/_alias_httpx.py
import httpx2

httpx2.alias_httpx()  # `import httpx` / `import httpcore` now resolve to httpx2 / httpcore2
```

The call affects the whole process: every later `import httpx` yields `httpx2`, and every `import httpcore` yields `httpcore2`, without edits to other files' imports.

**2. Register it.**

```toml
# pyproject.toml
[tool.pytest.ini_options]
addopts = "-p tests._alias_httpx"
pythonpath = ["."]
```

**3. Preserve existing options.** If the project already sets `addopts`, add the flag to that value and keep what was there. A project with `addopts = "-q"` ends up with `addopts = "-q -p tests._alias_httpx"`. Projects that configure pytest in `pytest.ini`, `setup.cfg` or `tox.ini` use the equivalent settings in those files, which behave the same way.

**4. Know which tests need none of this.** Some tests avoid patching and supply a fake transport directly, as in `httpx2.Client(transport=httpx2.MockTransport(handler))`, where `handler` maps an `httpx2.Request` to an `httpx2.Response`. For those, changing the import from `httpx` to `httpx2` is the complete migration, with no alias plugin involved.